**Worked example: a portfolio manager looks up a fund with the Clarity AI plugin**

Consider a portfolio manager who wants to know how one investment fund may be classified under SFDR 2.0, the European Commission's proposed framework. Portfolio managers are among the users that Clarity AI names as ideal for its Claude plugin, alongside ESG analysts and compliance teams, when they are getting ready for the regulatory transition ahead of the publication of final rules.

The manager starts from the plugin's Claude marketplace listing, which carries an "Add to Claude" link. Four tools come with the plugin: `search_securities`, `sfdr20_check`, `sfdr20_check_by_query` and `interpret_sfdr20_result`.

Next the manager has to identify the fund. The plugin accepts three kinds of search:

- the fund's name,
- its ISIN, a security identifier,
- its CUSIP, another security identifier.

If the manager has only the name to hand, that is a supported way to search. If an ISIN or a CUSIP is available, either can be used instead.

For the fund it finds, the plugin returns a simulated SFDR 2.0 Article classification. The manager reads this as a simulation of how the fund may be classified under the proposed framework.

One further point bears on how the manager uses the result. Clarity AI describes the plugin as a live tool, and says it will evolve as Clarity AI learns more from EU discussions and guidance that are still ongoing.